Topaz et al. (Lancet 2026) documented an AI-driven pattern of citation fabrication, according to the Claude marketplace listing for the Scholar Sidekick plugin. The listing states that the dominant pattern was a real DOI paired with an invented title. Simple identifier resolution cannot catch it, since the DOI itself is real. Scholar Sidekick's `verifyCitation` tool addresses the pattern by comparing the cited title with the resolved record.